**Questions and answers on Zoom Events scopes for files, hubs and sessions**

*Where are these scopes documented?*
They appear in the granular OAuth scopes reference of the partner-built Zoom plugin for Claude, in Anthropic's knowledge-work-plugins GitHub repository. Its tables list Zoom API endpoints beside their scopes.

*How many scopes does each endpoint have?*
Across the Zoom Events Files, Hubs, Registrants, Reports, Sessions, Speakers and Ticket Types groups, each endpoint has two. One is a base scope shaped `zoom_events:<action>:<resource>`, and the other adds `:admin` to the end, as in the pair `zoom_events:read:session` and `zoom_events:read:session:admin`.

*Does a multipart upload need a different scope from a plain file upload?*
It does not. The three file endpoints, which are "Initiate and complete the multipart file upload", "Upload events multipart files" and "Upload events file", share `zoom_events:write:file_upload` and `zoom_events:write:file_upload:admin`.

*Which scopes cover hubs?*
Three base scopes are for listing: `zoom_events:read:list_hubs` for hubs, `zoom_events:read:list_hub_hosts` for hub hosts and `zoom_events:read:list_hub_videos` for hub videos. A new hub host is created with `zoom_events:write:hub_host` and removed with `zoom_events:delete:hub_host`.

*What do the core session endpoints use?*
Creating a session is listed under `zoom_events:write:session`, changing one under `zoom_events:update:session` and deleting one under `zoom_events:delete:session`. Reading is split in two, with `zoom_events:read:list_sessions` for the list of sessions and `zoom_events:read:session` for a session's information.